**Where do batches live in the Anthropic C# SDK?**

*I have an `AnthropicClient` in my .NET project. How do I get to the batch functionality from it?*

The Message Batches API, which lets you submit a set of message requests as one batch and collect the results later, hangs off the messages service: `client.Messages.Batches`. Three methods there cover the usual workflow. `Create` submits the batch, `Retrieve` fetches its current state by ID, and `ResultsStreaming` yields the results once processing has ended.

```csharp
AnthropicClient client = new();

// client.Messages.Batches.Create(new BatchCreateParams { ... })
// client.Messages.Batches.Retrieve(batch.ID)
// client.Messages.Batches.ResultsStreaming(batch.ID)
```

You call the first two with `await` and consume the third with `await foreach`.